The recommended free disk space for Claude Desktop on third-party (3P) depends on the platform: 20 GB or more on macOS and on Windows, and 25 GB or more on Linux (beta). The space must be free on the drive that holds the application-data directory. The app runs a virtual machine on the device for tasks, and it can refuse to download that virtual machine when less than about 16 GB is free.